A report or question coming back to the session's agent in a multiagent Claude Managed Agents (beta) session is visible on the primary thread's stream as `agent.thread_message_received`. In the other direction, a task or follow-up that the session's agent passes to another agent shows up as `agent.thread_message_sent`. Child-thread transitions are cross-posted to that same stream, so a client reading it can follow child-thread activity as well.